**Writing onboarding notes for a teammate. How do people get into the Claude Console when the company uses Claude Platform on AWS?**

Tell them to start at the AWS Console. For customers of Claude Platform on AWS, the Anthropic-operated platform accessed through an AWS account, sign-in to the Claude Console goes through the AWS Console.

The Claude Console is Anthropic's web interface, located at platform.claude.com. After signing in, your teammate can view usage, cost and workspaces there. It's worth adding one line to your notes about what lives elsewhere: the subscription and billing for Claude Platform on AWS are managed in AWS Marketplace.